For an internal wiki at a consumer-electronics review site, a developer is recording what happens when the writing assistant names a Claude model and sets nothing else. He assumed the four candidates share the same defaults and the same knowledge.

They don't. On the Claude API, the effort parameter, which steers how much the model thinks, defaults to `high` on Claude Fable 5.2 and to `medium` on Claude Opus 5.6, Claude Sonnet 5.6, and Claude Haiku 5.5. The reliable knowledge cutoff is October 2026 for Opus 5.6 and Sonnet 5.6, and June 2026 for Fable 5.2 and Haiku 5.5, so the priciest of the four does not have the most recent cutoff.

Adaptive thinking, where the model decides how much to think, is always on for Fable 5.2, Opus 5.6, and Sonnet 5.6. Haiku 5.5 is listed as adaptive without being always on.